An aquarium's exhibit-guide assistant should now just chat, with none of the extras attached during prototyping. The Go developer leaves those extras out of her update, yet they're all still there afterwards.

Omitted fields are preserved when an agent in Claude Managed Agents (beta) is updated, so silence removes nothing. To empty `tools`, `mcp_servers` or `skills`, the update must send an empty array or null for that field. Any array that she sends fully replaces the stored one.

The null value for `tools` depends on the SDK language. In Go it is `param.NullSlice[[]anthropic.BetaAgentUpdateParamsToolUnion]()`, set on the `Tools` field. Java uses `Optional.empty()`, Rust uses `Nullable::Null`, and Ruby uses `nil`. A Python teammate would pass `None`:

```python
client.beta.agents.update(agent.id, tools=None)
```